"Request failed" is all that the log says. A C# developer at a fleet-maintenance software firm wrapped his storage setup calls in a handler that swallows the exception and prints that fixed string, and now he can't tell why Anthropic refused to accept the company's Amazon S3 bucket.

He is calling the Admin API for customer-owned storage, the Enterprise Frontier Safeguards feature (in beta) that keeps a workspace's Sealed Safety Data in your own bucket. When the API refuses one of these requests, the C# SDK call fails with an error whose text contains the entire response body, as it does in the other Anthropic SDKs. The field to look for in that body is `error.details.error_code`.

His handler should log the error's text instead of discarding it. If he sends the request with the `ant` CLI, the whole response body is printed, and he can look for the same field there.